Developers using Claude Managed Agents on Anthropic's infrastructure describe a container setup once and reuse it, while Anthropic takes care of scaling, the container lifecycle and the orchestration of work. That reusable description, a configuration template from which containers are spun up, is called an environment. It has to exist before a session does, because session creation cannot go ahead without a reference to it. The reference is passed as `environment_id`.